A subtitling studio has two agents, an older one pinned to `claude-opus-4-5-20251101` and a newer one on `claude-haiku-5-5`. Both should now run overnight with no one starting them, and the developer wonders whether either must change models first.

Neither must. Scheduled deployments in Claude Managed Agents (beta), which start an agent's sessions on a cron schedule, support both of those models. The full list of supported models is:

- Fable: `claude-fable-5-2`, `claude-fable-5-1`, `claude-fable-5`
- Mythos: `claude-mythos-5-2`, `claude-mythos-5-1`, `claude-mythos-5`, `claude-mythos-preview`
- Opus: `claude-opus-5-6`, `claude-opus-5-5`, `claude-opus-5`, `claude-opus-4-8`, `claude-opus-4-7`, `claude-opus-4-6`, `claude-opus-4-5-20251101`
- Sonnet: `claude-sonnet-5-6`, `claude-sonnet-5-5`, `claude-sonnet-5`, `claude-sonnet-4-6`
- Haiku: `claude-haiku-5-5`, `claude-haiku-4-5-20251001`

She can keep both agents as they are and create a deployment for each through the Deployments API.